Marisela maintains a scheduling tool for a chain of language schools and keeps wondering why some meeting times end in a letter Z while others do not. The API Architecture guide in the rest-api skill of the Zoom plugin, a partner-built plugin in anthropics/knowledge-work-plugins, explains that the Zoom REST API uses ISO 8601 timestamps in two variants. The pattern `yyyy-MM-ddTHH:mm:ssZ`, as in `2025-03-15T10:00:00Z`, is UTC time. The pattern `yyyy-MM-ddTHH:mm:ss`, as in `2025-03-15T10:00:00`, has no Z and is local time, read together with the `timezone` field. The guide adds a warning that matters for her attendance reports: some Zoom Report APIs accept only the UTC format. Before calling any endpoint, she should check its reference to see which format it accepts.